"Latency optimization on the Claude API", a runnable notebook in the Claude Cookbook, works through latency reduction step by step on a sample agent. Latency here means the time needed to process a prompt and generate an output. The notebook applies a single technique at a time. Alongside the speed work, it checks that the quality of the agent's output remains above a threshold.